**Spreadsheets, whiteboards, dashboards in Claude: which plan?**

All three need a paid Claude plan: Pro, Max, Ultra, Team, or Enterprise. They are kinds of artifacts, the work Claude builds in a panel next to your chat. Claude Sheets makes spreadsheets, Claude Whiteboards makes shared boards, and Claude Data makes dashboards. Sheets and Whiteboards are in beta. The Free plan doesn't include these three, though it does cover Claude Docs, Slides, and Design. On Team and Enterprise, an owner of your organization decides which kinds you can use, so one of them may be unavailable to you even on those plans.